# Questions and Answers on the launch-watcher Agent Definition

Launch-watcher is an agent in the `product-legal` plugin (the Product Counsel Plugin) of Anthropic's claude-for-legal repository. Its definition opens with this frontmatter:

```
---
name: launch-watcher
description: >
  Monitors the launch tracker (Jira/Linear) for upcoming launches that likely
  need legal review, flags them before product counsel gets surprised. Runs
  daily. Trigger: "what launches are coming", "what should I know about",
  "launch radar", or on schedule.
model: sonnet
tools: ["Read", "Write", "mcp__jira__*", "mcp__linear__*", "mcp__*__slack_send_message"]
---
```

**Which model and tools are configured?** The model setting is `sonnet`. The tool list holds `Read`, `Write`, the Jira and Linear tools matched by `mcp__jira__*` and `mcp__linear__*`, and a Slack messaging tool matched by `mcp__*__slack_send_message`. The `mcp__` prefix marks tools from MCP (Model Context Protocol) servers.

**What starts it?** Three phrases are listed, "what launches are coming", "what should I know about" and "launch radar", and it can also be run on a schedule.

**Is Slack mandatory?** It is not. A Slack MCP server must be configured in the user's environment for the digest to be posted to Slack. Where none is available, the instructions direct the agent to write the digest to a file with a name such as `launch-radar-[date].md`. The filtering logic does not depend on which delivery path is used.

**Does tracker access mean it can hold up a launch?** The agent file rules that out: launch-watcher does not block launches and makes no ticket status changes.

**Will it message product managers or complete the review?** It is told to do neither. It posts to the legal channel, leaving counsel to reach out if needed, and it only flags launches, with a human doing the full launch review.